**Briefing: the GetSearchablePDF connector**

*Purpose.* The Claude marketplace lists GetSearchablePDF with a one-line description: "Turn scanned PDFs into searchable PDFs, within the chat." A searchable PDF, in this sense, is one that carries a text layer. Once GetSearchablePDF has added that layer, the text in the document can be searched, selected and copied.

*Accepted material.* The connector works on scanned PDFs and on images. Two image formats are named, PNG and JPEG.

*Tools.* Five tools come with the connector, and every name begins with the prefix `searchable_pdf_`:

```
searchable_pdf_convert
searchable_pdf_pages_left
searchable_pdf_prepare_upload
searchable_pdf_redo_with_ocr
searchable_pdf_status
```

The letters OCR in the fourth name stand for optical character recognition. The marketplace listing presents these tools by name only.

*Data handling.* Two statements about user files appear in the GetSearchablePDF listing, and both are the listing's own claims. The first concerns retention: files are deleted after 60 minutes, and so are the searchable versions made from them. The second concerns training: the files and their searchable versions are never used for it. In the listing's words, "Files and their searchable versions are deleted after 60 minutes and are never used for training."